At a recipe startup, an editor keeps one long chat open with the team's content agent all afternoon. Around four o'clock every new message, even a one-line request, comes back as a spending error. The developer, Noor, had expected each message to get a fresh allowance.

The agent uses streaming input in the Claude Agent SDK for TypeScript, and there the budget total keeps accumulating across messages. Once spend reaches `maxBudgetUsd` (`max_budget_usd` in Python), later messages in the same conversation end with the `error_max_budget_usd` result. A `/clear` starts the budget over. Noor can detect the result and tell the editor what happened:

```typescript
if (message.type === "result" && message.subtype === "error_max_budget_usd") {
  console.log("Budget reached for this conversation. Use /clear to start over.");
}
```

She should also choose a cap sized for a whole conversation.